# Timeline: A Participant's Path Through the Research Desk Workshop

The Research Desk is a build-it-yourself Claude Managed Agents workshop in anthropics/cwc-workshops. A participant's path can be laid out in stages.

**Before starting.** The participant needs Node.js 22+ and an Anthropic API key with Managed Agents access.

**First launch.** After `npm install`, the participant runs `cp .env.example .env.local`, sets `ANTHROPIC_API_KEY` and `EDGAR_IDENTITY`, and runs `npm run dev`. The app serves at http://localhost:3100.

**The acts.** `WORKSHOP.md` guides the build in acts. They walk through filling in the numbered `TODO(workshop-N)` stubs that the `main` branch leaves for the dispatch handler, the outcome kickoff, the memory mount, the agent definitions and the chat round-trip. With the directory open in Claude Code, the bundled `/workshop` skill serves as coach. Commands such as `/workshop act 1` and `/workshop next` have it make or guide each change and explain it. The `solutions/` directory holds finished versions of the stubbed files.

**Once, inside the app.** **Setup → Provision the desk** is done a single time, ahead of using the Scorecards and Desk tabs.

**With each analysis.** An analyst agent, which covers one ticker, writes `scorecard.json` as a session output. The server then downloads, validates and tabulates the scorecards, which the console shows as a table with CSV.

**Every week.** A standing desk memo comes from Managed Agents Deployments, a feature that the workshop's README marks as a research preview.